An output file that is absent right after a Claude Managed Agents session (beta) goes idle may simply not be listed yet, since files can take a few seconds to appear. A C# client that collects files as soon as it sees `BetaManagedAgentsSessionStatusIdleEvent` should allow for this delay and retry when something is missing. The call to retry is the session-scoped `client.Beta.Files.List`, which takes `ScopeID` and the `Betas` value `managed-agents-2026-04-01`.